Fully cutting off an app from Anthropic's agent takes more than one step. Disconnecting it ends new access immediately and erases Claude's copy of the app's sign-in token. Revoking the access at the service itself means removing Claude in the service's own connected-apps settings. Anything already learned from the app persists until the user deletes the agent's data. Connections are shared with Claude: they carry over, and turning one off in either place turns it off in both Claude and Claude Duet, the agent in question.